A controller compares an exported list of counterparties against what she sees on screen in TRES Finance and asks whether the two come from the same place. She also wants to know whether her company's own wallets are mixed in. The `tres-export-3rd-party-contacts` skill in the TRES Finance plugin gets its data from the GraphQL query `accountTxsSummary` with `identificationState: "UNIDENTIFIED"`. The TRES UI runs that same query to fill the "Unidentified Addresses" tab under Accounts, so the export and the tab share a data source. On her second point, the query already leaves out wallets owned by the organization. What comes back is limited to external counterparty addresses that nobody has named yet, which are the ones the exported workbook asks her to label.